**Q: My gut says most SaaS deals go bad because someone misses the cancellation deadline. Does Anthropic's legal plugin see it that way, and what does it look at?**

It does. The saas-msa-review skill in the commercial-legal plugin (claude-for-legal repository) calls this the single most common way a SaaS deal goes wrong: nobody notices the renewal notice window, and the customer is locked in for another year at a higher price. Its auto-renewal check compares four elements with the team's `SaaS positions`:

- Renewal term length: same as initial, longer, or multi-year auto-convert
- Notice-to-cancel window: the number of days before renewal
- Notice method: email, written notice to legal, portal-only, or certified mail
- Price on renewal: same, CPI-capped, then-current list, or uncapped discretionary